"The organization I want isn't in the list," a customer of a real-estate listing tool writes to support. She is trying to have her brokerage pay for the tool's Claude usage and sees only a personal side project to choose from.

The tool uses Linked billing, a beta feature of the Claude API. On its approval page, the customer signs in to Claude if needed, selects the organization to link, and approves. The page lists only the organizations that belong to the signed-in Claude account. An organization outside that account won't be offered, so the developer's first question is which account she signed in with.

The choice matters because the selected organization is the one that pays. To have the brokerage billed, she needs to be signed in with an account that has the brokerage's organization, and select it.